Crew schedules at a regional airline are summarized by Claude, which the airline accesses through Claude Models on Google Cloud (Anthropic managed). A developer borrows a script that reads an organization's request and token ceilings. It points at `https://api.anthropic.com` and expects an Admin API key, so she wonders whether the approach applies to her setup at all.

It applies, with two substitutions. The script uses the Rate Limits API, and on Claude Models on Google Cloud (Anthropic managed) the endpoints that read limits can be called. She replaces `https://api.anthropic.com` with the platform's base URL, and she replaces the Admin API key with the platform's credentials.

This availability covers the read endpoints, such as `/v1/organizations/rate_limits`, which returns the organization-level limits for the Messages API and its supporting resources. That is enough for the airline's proxy to load current limits at startup and refresh them on a schedule.